An on-call engineer for a warehouse-robotics dashboard spots refused requests from Anthropic's roles against the company's S3 bucket, plus a tiny object that appears under `verify/` and disappears. She suspects a misconfiguration.

This activity is consistent with how Enterprise Frontier Safeguards (EFS) checks a customer-held bucket. **Test setup** in the Claude Console, and the checks that run later, do three things. They read the bucket's configuration. They try the IAM roles that the CloudFormation stack created, and some of those attempts are supposed to be refused. They also write, read and delete one small test object under `verify/` or `safeguards-data/verify/`.

Transcripts have a check of their own, which writes and deletes one object under `transcripts/test-setup/`. A refusal during these checks is not in itself a reason to edit roles or policies, which are meant to stay as deployed.